Putting all bidders on one email's To or CC line reveals to each of them who they are competing against. To avoid that, every supplier gets a separate draft with only its own address on it. The buyer attaches the quote-request package, while the email text identifies that package by its title and revision. This one-draft-per-supplier rule is step 9 of the supplier loop in the Claude for Manufacturing plugin's `supplier-quote-request` skill.